**More conversations counted without more chatting**

A higher conversation figure after November 20, 2026 did not have to mean that users chatted more. Under the session rule introduced that day, any message earned its chat a place in the day's count, including a message tallied in `sessions`. Artifacts, separately, could move between `chat` and `sessions`. Both objects belong to `chat_cowork_unified_metrics` in the Claude Enterprise Analytics API's List User Activity endpoint, and the figure in question is `chat.distinct_conversation_count`.